**`wait_20261101`: type, name and a naming conflict**

`wait_20261101` is the `type` value that identifies the Claude API's wait tool for async tools, and its `name` is `wait`. The entry in `tools` looks like this:

```json
{ "type": "wait_20261101", "name": "wait", "max_wait_seconds": 600 }
```

Defining your own custom tool called `wait` doesn't give you the wait tool. The two also can't sit in `tools` together, so an existing custom tool with that name needs a new one.